# Four mistaken beliefs about the MCP connector, corrected

The MCP connector is Claude Platform's beta route from the Messages API to remote Model Context Protocol (MCP) servers: you pass `mcp_servers` and need no MCP client of your own. Each claim below is wrong.

**"`mcp-client-2025-04-04` is still the version to build on."**
That beta header is deprecated. The migration from it leads to `mcp-client-2025-11-20`, and swapping the header is only half the work, since tool configuration has to move as well.

**"Tool settings belong in the server definition."**
They did under `mcp-client-2025-04-04`, in a `tool_configuration` field. Under `mcp-client-2025-11-20`, they are MCPToolset objects placed in the request's `tools` array. The simplest one leaves all of a server's tools enabled:

```json
{
  "tools": [
    { "type": "mcp_toolset", "mcp_server_name": "example-mcp" }
  ]
}
```

The toolset pattern also lets you allowlist tools, denylist tools, or configure them individually.

**"A ZDR arrangement covers MCP traffic too."**
Zero data retention (ZDR) does not apply to the MCP connector. Whatever is exchanged with MCP servers, tool definitions and execution results included, falls under Anthropic's standard data retention policy.

**"Once an admin disables the connector, MCP tools are out of reach."**
The Claude Console setting **Allow access to the MCP connector**, offered on the Claude API, Claude Platform on AWS, and Claude Models on Google Cloud (Anthropic managed), has no effect on MCP clients you operate. With it turned off, you can run your own client and use the SDK's client-side MCP helpers, which convert MCP types into Claude API types. In Python, for example, `async_mcp_tool(tool, mcp_client)` prepares an MCP tool for `client.beta.messages.tool_runner()`.